**Q: Coming back to the Claude API after a long break. I remember a single org setting for keeping traffic in the US. How does today's setup differ?**

That legacy opt-out worked at the organization level and restricted all requests to US-based infrastructure. The data residency controls that replaced it operate at two narrower levels.

**Per request:** the `inference_geo` parameter, supported on Claude 4.6 and later models, selects `"us"` or `"global"` for an individual API call.

**Per workspace:** two Console settings enforce a geo policy across all keys in a workspace. `allowed_inference_geos` lists the geos the workspace may use, and a request naming any other geo gets a 400 error. `default_inference_geo` is the fallback when a request leaves the parameter out.

One workspace can now be US-only while another allows both geos.